**Example curl call to List organizations**

List organizations, the Compliance API endpoint at `GET /v1/compliance/organizations` in the Claude API, can be called from a shell with curl:

```bash
curl https://api.anthropic.com/v1/compliance/organizations \
    -H 'anthropic-version: 2026-10-21' \
    -H "Authorization: Bearer $ANTHROPIC_COMPLIANCE_API_KEY"
```

The call sends two headers. One sets `anthropic-version` to `2026-10-21`, and the other authenticates with a compliance API key, read from the `ANTHROPIC_COMPLIANCE_API_KEY` shell variable and presented as a bearer token. No query parameters are included, so the default `limit` of 1000 applies.